**Three app patterns that Claude extends, per Anthropic**

Personalized prompts in a journaling app, contract summaries in a document app, and explanations pitched at a student's level in a learning app are three patterns Anthropic said adding Claude extends. In its June 8, 2026 post introducing a Swift package for calling Claude, Anthropic described them as on-device features that were already being powered by Apple's Foundation Models framework.